**Q: For the inputs review of my Claude eval, I figured a sample of 20 prompts, each trimmed to 200 characters, plus a feedback form. Good enough?**

That design misses on three points. An inputs review page shows every input, so sampling is out. Each one appears in full, together with its id and tags, so trimming is out as well.

The form is also unneeded, since answers come back in chat, by case id. The page prints the question the user is answering and explains that way of replying, for instance: "Do these inputs reflect real usage? Reply in chat and cite cases by id." Long inputs can start collapsed, as long as the full text is on the page.